**Handoff note: your first steps on the Claude cost-reduction project**

You are inheriting an eval, an older Claude model in production and a goal of lower cost at equal or better quality. We will search a grid of model tiers by effort levels. Here is what to do before opening it.

Start with the transcripts of the baseline repeats we ran to size the noise bar. Pull output-token share and turns per task from them. Don't schedule new runs for those two numbers, because the data already exists.

Next, run one or two cheap cells on the old model at a different effort level. That measures effort sensitivity, the third signal, and it happens before any grid spending. Together the three signals form the round-0 diagnostic.

Then match the workload to a profile:

- **Output-heavy, multi-turn, effort-sensitive.** Expect the winner near the low-effort cells of the top rows, and budget repeat runs there.
- **Input-heavy, single-shot, effort-flat.** This is the exception class, in which per-token price dominates. Expect to step down fast, and save repeats for the bottom rows.

If we land in the second profile, you may be tempted to begin at a small model. Please don't. The diagnostic decides where repeats are spent and never where the walk enters. In both cases the first cell is the highest cost-plausible new-generation tier at low effort. From there each pass or fail points to a clear next move, the opening probe is that tier's cheapest cell and so has a bounded cost, and the top row doubles as a test of whether savings are a realistic goal for this eval.